Every agent in a customer's organization can obtain a token from an authorization server that looks at nothing beyond the issuer of a workload authorization grant, the beta JWT sent for Claude Managed Agents. Enforcing the customer's policy per agent addresses this, with `workspace` and `agent_id` available for tighter limits. A value like "Ticket triage" in `nickname` must never decide access. The pair that establishes an agent's identity is `iss` together with `sub`.